Two mistakes are possible when deciding that a backup model answered a `claude-fable-5-2` request sent with the Claude API's beta `fallbacks` parameter. Looking only for `fallback` blocks in the content overlooks sticky turns, which have none. Ignoring `stop_reason` credits a model that may itself have refused. A Python helper avoids both by searching the usage iterations for a `fallback_message` entry:

```python
def fallback_model(response):
    fallback_ran = any(
        entry.type == "fallback_message" for entry in response.usage.iterations or []
    )
    if fallback_ran and response.stop_reason != "refusal":
        return response.model
    return None
```